**Deploy error: `Container manifest type … must support amd64/linux`**

Seeing `Container manifest type … must support amd64/linux` while deploying Claude apps gateway on Google Cloud points at how the container image was built. Either the build machine had a non-amd64 architecture, or buildx output an OCI image index that the deploy doesn't accept. One remedy covers both situations, so there is no need to work out which applied: build the gateway image again and pass the pair of flags shown here.

```bash
--platform=linux/amd64 --provenance=false
```